Fatima, a tools engineer, has the daily error triage running and wants to extend it with another place to store memory or credentials. She asks how much plumbing that takes. In the Sentry triage quickstart for Claude Managed Agents (`anthropics/claude-quickstarts`), a new resource is one more file, such as `memory_stores/<name>.yaml` or another `vaults/<name>.yaml`. She adds it to the `ant apply` line in `setup.sh`, the provisioning script, where the `ant` CLI command is:

```
ant apply --yes agents environments vaults
```

The new resource's ID lands in `claude-lock.json`, the same file that records the IDs of the agent, environment and vault. To use the ID in code, Fatima reads it with `lockfile_id()`, the way `deploy.py` does.